**Q: What should an MCP tool's error message contain?**

Two things, every time: what went wrong and what Claude should do next.

Suppose your MCP server books meeting rooms. It has a `book_room` tool that takes a room ID and a `find_available_rooms` tool that lists each available room's name and ID. If `book_room` receives an ID that doesn't exist, a good message reads:

```plaintext
No room has the ID 612. Call find_available_rooms to look up the room's ID.
```

The first sentence, "No room has the ID 612," states the problem. The second, "Call find_available_rooms to look up the room's ID," gives the next step. Claude can't see the tool's code, so both parts have to be written into the message.